**Q: My fractions lesson has a story problem my lower group finds hard. When k12-lesson-differentiation builds the tiers, what can it change and what has to stay?**

Rule R6, "Invisible modifications," in the math reference of Anthropic's k12-lesson-differentiation skill keeps the same story, context and core problem across all levels. Three things may differ: the scaffolds on the worksheet, the teacher's conferring supports, and the depth of the extension prompt. Three must not: the problem context, the core question, and the structural challenge the standard targets. Numbers stay the same by default. They may change for the Below tier only if the mathematical structure is fully preserved and the key challenge remains. For your lesson, that means the fractions are not converted to whole numbers.